A podcast-production startup wants show notes to appear on screen as its agent drafts them. The lead engineer wonders whether picking a certain model would get a generally available version of that live text, and which header the HTTP client must send.

The feature is event deltas in Claude Managed Agents, which preview response text while the model is still generating it. Model choice doesn't change its status: event deltas are in beta on every model, whether the agent uses `claude-opus-5-6`, `claude-sonnet-4-6` or `claude-haiku-5-5`.

The required beta header is `managed-agents-2026-04-01`. Beta headers give access to experimental features before they join the standard API. The header alone doesn't start previews, so each stream connection also opts in with the `event_deltas[]` query parameter set to `agent.message`. A request that carries no managed-agents beta header at all can get a 404 on the stream URL.